**The Git providers setting in Claude Code on the web**

Git providers is a setting that Claude Code on the web gained with version 2.1.334 on December 1, 2026. It lets Owners on Team and Enterprise plans limit which GitHub organizations and which personal GitHub accounts can be linked to their organization. The setting is off by default.